When a React or Next app's layout covers the meeting in Zoom Meeting SDK Web Client View, the meeting container has to occupy the viewport and sit over other fixed elements. The Zoom plugin's `zoom-meeting-sdk-web-client-view` skill does this with three declarations, all carrying `!important`, applied to the element that the SDK adds as its main meeting container, `#zmmtg-root`:

```css
#zmmtg-root { position: fixed !important; inset: 0 !important; z-index: 9999 !important; }
```